Lena, a backend developer, wants to chart her own Claude Code usage in a collector on her laptop. She points `OTEL_EXPORTER_OTLP_ENDPOINT` at it in her shell, signs in to the company's Claude apps gateway through `/login`, and sees nothing arrive.

Developers signed in to the gateway through `/login` can't redirect telemetry exports with their own OTEL configuration, for two reasons. Claude Code applies the variables the gateway pushes at the managed tier, so each one overrides the value a developer sets for it locally. Separately, with OTLP/HTTP export enabled, the CLI ignores any locally configured endpoint, whether or not the gateway pushed the telemetry variables.

Lena's exports therefore go to the gateway. Changing that falls to her administrator: a gateway policy can name a collector as the endpoint so sessions export straight to it, and `telemetry.forward_to` in `gateway.yaml` lists the collectors the gateway relays to.